In a Claude Managed Agents session with multiple agents, the roster is read from `Session.agent` and does not appear again on a thread's agent definition. That per-thread definition is resolved for one `session_thread` and captures the agent as of the moment the thread was created. The beta Sessions API calls it `BetaManagedAgentsSessionThreadAgent`.